**Q: Am I right that a Zoom bot joining with an OBF token can't get in until the owner shows up?**

A: That's right. An OBF token lets the bot join "on behalf of" a Zoom user, and the Meeting SDK Bot (Linux) guide in the Zoom plugin, a partner-built Claude plugin in anthropics/knowledge-work-plugins, states that OBF requires the owner to be present. The guide therefore has the bot retry the join at a configurable interval until the owner joins. To keep the loop from running forever, it adds a circuit breaker, a limit that stops the retries after a set number of attempts. Its defaults are 5 attempts, spaced 60 seconds apart.